Calls to Claude succeed through the Anthropic SDK, but not one SDK span reaches the exporter. Begin with the installation, which should be the latest SDK version (`npm install @anthropic-ai/sdk@latest` in TypeScript). Look next at startup order, because the application's OpenTelemetry tracer provider must be registered ahead of the first call. Finish with the process environment, where a value of `false` switches the SDK's spans off. The variable to inspect is `ANTHROPIC_OPEN_TELEMETRY`.